Commands in the Bash sandbox of Claude Code's self-hosted runner can be handed a stand-in for the session token. Version 2.1.353 added this as `--hide-token-from-sandbox`, which is not available on Windows. Support for Claude Tag configurations on self-hosted environments arrived in that release too, as a public beta on Linux, and it works through this command:

```bash
claude self-hosted-agent-proxy
```